**Q: After moving to Anthropic PHP SDK 1.21.0, I can't find the Beta-prefixed type for the `plugin_name_taken` error. Was it deleted?**

It was renamed and moved. In version 1.21.0 (2026-12-14), which added plugins and plugin marketplaces outside beta, the error and details types for six errors lost their Beta prefix and moved out of the beta namespace for beta callers. The six are `plugin_name_taken`, `registration_pending`, `scan_failed`, `scan_pending`, `skill_name_taken` and `unsupported_charset`. Update your imports and type references for all of them.

Something else was removed in that release: a plugin installation setting's target no longer has an `organization_member` variant, so code that uses that variant needs changing.